**Delba de Oliveira on why to encode checks**

Delba de Oliveira, a member of the Claude Code team, argues that the more you encode for Claude to follow, the more often its response will land closer to what you want on the very first try. In her July 22, 2026 article on verification loops in Claude Code, she adds that the corrections you no longer make free your attention for the individual work that no skill can write down for you.